Marcus runs the nightly data jobs for a retailer. His saved Claude Code job knows how to debug them in general, but each failure is different, and he has been editing the saved prompt by hand to include the latest error.

The experimental Claude Code routine fire endpoint lets him leave the routine's prompt alone. Its request body has an optional string field, `text`, that supplies initial context for one run, such as an alert body, a failing log line, or a git diff. The routine receives it alongside its saved prompt:

```json
{"text": "Nightly export failed: timeout on step 4"}
```

The value can be at most 65,536 characters, so Marcus trims long logs first. The whole body is optional, and unknown fields are ignored, which means an extra field that he invents is dropped instead of being used as context.